Automation that manages a Claude Platform organization through the Admin API without a human login has limits around administrators. It cannot invite, change or remove admins, and it cannot write `admin` into a service account's `organization_role`, whether the account is new, existing or already an admin. That role is set in the Console or with an interactive token. These limits apply to the federated token, the Workload Identity Federation (WIF) credential that acts as a service account.